Tomás owns a landscaping company with a part-time bookkeeper. Payday is close, and his payroll software has stopped answering. He fears the whole plan is lost.

The plan-payroll skill in Anthropic's Small Business plugin does not abort when the payroll system fails. It tells Claude to fall back to the run sheet path, which yields a validated person-by-person sheet for manual entry, so the owner still gets a payroll they can run.

A related case is a run that cannot be staged or synced into the books, because of blockers or missing write access. Claude then says so in the final Step 4 recap and delivers the run sheet plus a journal-entry summary for the bookkeeper to key in. The blocker check in `payroll-prep`, the skill that prepares the run, decides which path applies.